**Q: I'm brand new to this. If I give Claude for Teachers a really vague math lesson request, what will it ask me, and what does it just assume?**

The math reference of the `k12-lesson-plan-creation` skill tells Claude to ask when key information is missing, in a set priority order: (1) grade level if missing, (2) topic if missing, (3) curriculum if it can't be inferred, and (4) state if it can't be inferred. Claude is instructed to infer everything else. Three defaults apply silently, without a question to you: a lesson length of 45–60 minutes, universal access design, and CCSS as the standards framework. The CCSS default is overridden when Claude detects your state from the conversation, in which case that state's framework is used.